The annual subscription to the Claude Pro plan is billed once a year at a discounted rate. It is the alternative to monthly billing, which runs $20 per month in the US and varies by region. Choosing the annual option lets an individual subscriber save compared with paying for Pro each month.